**Q: New to mods here. Which tool calls or file writes from my mod would sec-default treat as a copy of something the model asked for?**

Claude Code's built-in sec-default mod remembers the model's recent calls and compares what a person's mod does against them. Among tool calls and writes, three cases match. The first is a `$.tool.call` or `$.mcp.call` of the same tool on the same arguments. The second is a `$.tool.call` of a tool that runs a command or a script (Bash, PowerShell, Monitor, REPL, the desktop's workspace shell) whose input holds a remembered command or text whole. The third is a write to the file of a remembered Write, Edit or NotebookEdit. Processes that a mod starts are matched by their own rules.